**Q: Couldn't Claude just set up a scheduled job or hook that pushes new entries into claude-code-playground on its own? Seems like it would save time.**

Claude is told never to do that. According to the `CLAUDE.md` of anthropics/claude-code-playground, an entry is added by opening a pull request, and a maintainer reviews that pull request before it merges. The file forbids adding any workflow, hook, script or scheduled task that publishes entries automatically, so a scheduled job and a hook are both ruled out by name. The repository's `README.md` adds that outside contributions are not yet accepted, and that issues and pull requests from outside Anthropic may be closed without review.